Ad-hoc edits to a governance document, made without proper community input or with no clarity about who may make them, were a risk for the Model Context Protocol (MCP) project because its governance document had no defined way of being amended. The project chose to fix this during a period of stable leadership, so that continuity would be secured before it was tested. The proposal that supplied the amendment process, alongside a succession process for Lead Maintainers, was SEP-2085, dated 2025-12-05.